The Ralph Loop plugin for Claude Code is built on a Stop hook, a script at `hooks/stop-hook.sh` that intercepts Claude's attempts to exit. Its README outlines the sequence:

```bash
# You run ONCE:
/ralph-loop "Your task description" --completion-promise "DONE"

# Then Claude Code automatically:
# 1. Works on the task
# 2. Tries to exit
# 3. Stop hook blocks exit
# 4. Stop hook feeds the SAME prompt back
# 5. Repeat until completion
```

Because the hook blocks the normal session exit, the loop happens inside the current session, and the user does not need an external bash loop.